**Locating and loading an MCP Apps `ui://` resource**

A host that needs the `ui://` resource of an MCP Apps tool has two steps to take in the Claude Agent SDK for TypeScript, both available from release 0.3.280. First it finds the resource through the tool's `ui` metadata, exposed under `_meta` on the tool entries that `mcpServerStatus()` reports. Then it fetches the resource from the server, which must be one Claude Code connected, by calling `readMcpResource()`, an alpha API.